It is day one of a side project: a book-club app that suggests discussion questions. The developer has his laptop open and wants his local test script to reach the Claude API. His notes from another service say to paste a secret into a text file, and he wonders what Anthropic suggests instead.

For local development, the recommended method is signing in with `ant`, Anthropic's command-line tool. Once the CLI is installed, he runs:

```bash
ant auth login
```

His browser opens. On the first sign-in he selects an organization, if he belongs to more than one, and then a workspace. From then on, both the SDK and the CLI use those credentials automatically, unless `ANTHROPIC_API_KEY` is set.

This advice is for local work. Code running in CI or on a server with an identity provider should use Workload Identity Federation.